**`thinking_mismatch_allowed` entries**

`thinking_mismatch_allowed` is an entry reported in a response's `input_transformations` when a `thinking` block failed the preserved-thinking check, meaning it no longer matched its conversation, but the request got no error. One entry appears per failed block. It is reported when the request carries the beta header alone, without `prefix_mismatch_behavior`:

```text
anthropic-beta: thinking-binding-controls-2026-08-01
```

Failing without an error is possible on Claude Fable 5.1, Claude Opus 5.5, Claude Sonnet 5.5 and Claude Haiku 5.5.